Omar, a solo founder building a bookkeeping assistant, has just added a new plugin to Claude Code and is staring at an empty prompt. He knows it helps with tracing and evaluating agents but is unsure how to phrase a first request.

The MLflow Skills plugin takes ordinary requests and routes each to the appropriate skill. Its suggested prompts give Omar five starting points:

- "set up MLflow for my project"
- "instrument my agent with MLflow tracing"
- "evaluate my agent's response quality"
- "analyze this trace — why did it fail?"
- "fix this agent issue"

Since his project is new to MLflow, the open-source observability and evaluation platform behind the plugin, the setup prompt is a natural first one for him. The plugin requires MLflow 3.8+.